Whenever a data scientist joins his team, engineering manager Omar messages an administrator to get the newcomer into the team's Anthropic workspace, then asks again to confirm who is in it. He would like his team's Go chat bot to handle both requests.

The Anthropic Go SDK provides the beta sub-service `client.Beta.Organization.Workspaces.Members`. Its `Add` method puts a member into a workspace through POST /v1/organizations/workspaces/{workspace_id}/members and returns `*anthropic.BetaWorkspaceMember`. Its `List` method sends GET to the same path and returns `*pagination.Page[anthropic.BetaWorkspaceMember]`. Both take the workspace ID as the string argument, followed by their own params struct.

```go
// body is an anthropic.BetaOrganizationWorkspaceMemberAddParams
member, err := client.Beta.Organization.Workspaces.Members.Add(ctx, workspaceID, body)

// query is an anthropic.BetaOrganizationWorkspaceMemberListParams
page, err := client.Beta.Organization.Workspaces.Members.List(ctx, workspaceID, query)
```